**New spans after upgrading the Anthropic PHP SDK**

A PHP app that registers a global tracer provider will find spans created by the Anthropic SDK among its exported traces after an upgrade, and its requests will carry trace context headers taken from the global propagator. This comes from the native OpenTelemetry support that version 0.58.0 introduced on 2026-10-14. There are two ways to switch it off. One is the environment setting `ANTHROPIC_OPEN_TELEMETRY=false`; the other is this argument passed to the client:

```php
openTelemetry: false
```